**Q: I'm new to insurance terms. The Acme Insurance manual in the claude-cookbooks desk_agent eval has two totals, "gross indemnity" and "amount payable". How do they differ?**

The only difference is the deductible. Step 9.8 of the fictional manual defines them this way:

- Gross indemnity = vehicle amount before the deductible + payable towing + payable rental.
- Amount payable = vehicle amount after the deductible + payable towing + payable rental.

The vehicle amount is the adjusted repair cost, or the total-loss figure if the car is totaled. Each total has its own use in the verdict step, 9.10. Gross indemnity is compared with the handling adjuster's indemnity authority to decide whether a supervisor is needed, while amount payable is the figure reported with an APPROVE or SUPERVISOR verdict.